**The pull request template in anthropics/claude-quickstarts**

Claude Quickstarts is a collection of projects meant to help developers start building applications with the Claude API. Its GitHub repository, anthropics/claude-quickstarts, keeps a template for pull requests, which are proposed changes to the repository, at `.github/pull_request_template.md`.

The template is divided into six sections, in this order: Description, Quickstart, Type of Change, Testing, Screenshots and Additional Notes. Description comes first and asks contributors to describe the changes they have made. Screenshots is conditional: it asks for screenshots "if applicable," to help explain the changes. Additional Notes closes the template with room for further context.

Two of the sections classify a change by means of checkboxes. The Quickstart section lists three projects by name, along with a fourth option, N/A:

```markdown
## Quickstart
- [ ] Computer Use Demo
- [ ] Customer Support Agent
- [ ] Financial Data Analyst
- [ ] N/A
```

Directly below it, the Type of Change section records the nature of the work with five boxes:

```markdown
## Type of Change
- [ ] Bug fix
- [ ] New feature
- [ ] Documentation update
- [ ] Code refactoring
- [ ] Other (please describe):
```

The last of these differs from the other four because it asks for text as well as a check mark. A contributor whose change is not a bug fix, a new feature, a documentation update or code refactoring picks Other and describes it.